Hana, a communications manager at a museum, wants to understand what steers each stage of her brand tool, from finding old style guides to writing a press release.

In the Brand Voice plugin that Tribe AI built for Claude Cowork, that role belongs to skills, which provide domain knowledge and orchestrate workflows. There are three, all under `skills/`, and each has a `SKILL.md` file and a `references/` folder:

```
skills/
├── discover-brand/            # discovery orchestration
├── brand-voice-enforcement/   # enforcement orchestration
└── guideline-generation/      # generation orchestration
```

`discover-brand` orchestrates the search for brand materials, `guideline-generation` orchestrates producing guidelines from them, and `brand-voice-enforcement` orchestrates writing content against those guidelines. To see how a stage is run, Hana opens that skill's `SKILL.md`, and for the details she looks in its `references/` folder.